**Four misconceptions about turning off thinking in the Claude Messages API**

Thinking is the reasoning that Claude does ahead of its answer. On some models, a Messages API request can switch it off through `thinking.type`. Several beliefs about that switch are wrong.

**"It's a free speedup."** It has a price. Answering with no reasoning first saves time and tokens when a task is short and routine, but quality drops when a task has several steps. The better first move is to lower effort, the setting that makes responses faster or cheaper.

**"Every Claude model allows it, and newer ones certainly do."** Many models don't. Claude Sonnet 5.6 is one: it always thinks, even though Claude Sonnet 5.5 can skip up-front thinking at `high` effort or lower. A team that ran with thinking off and wants to adopt Claude Sonnet 5.6 should start that model at `low` effort.

**"It's how you keep reasoning text away from users."** A separate control does that. The thinking configuration has a `display` field, and setting `display` to `"omitted"` hides the thinking text. If concealing the text is all that is wanted, that setting is the one to use, and thinking stays on.

**"It rules out zero data retention," or "It guarantees zero data retention on any model."** Neither statement is accurate. The feature is eligible for zero data retention (ZDR), and restrictions apply to Covered Models.